# Review notes: a PHP shipping quote script that calls Claude

The pull request adds a command-line script built on the PHP SDK's tool runner, a beta helper that runs tools when Claude asks for them. This is the revised version.

```php
$quote = new BetaRunnableTool(
    definition: [
        'name' => 'quote_shipping',
        'description' => 'Quote a shipping price for a parcel.',
        'input_schema' => [
            'type' => 'object',
            'properties' => ['kilograms' => ['type' => 'number']],
            'required' => ['kilograms'],
        ],
    ],
    run: fn (array $input): string => json_encode([
        'price' => $input['kilograms'] * 2,
        'currency' => 'EUR',
    ]),
);

$runner = $client->beta->messages->toolRunner(
    maxTokens: 1024,
    messages: [['role' => 'user', 'content' => 'What does a 3 kg parcel cost?']],
    model: Model::CLAUDE_OPUS_5_6,
    tools: [$quote],
);

foreach ($runner as $message) {
    foreach ($message->content as $block) {
        switch (true) {
            case $block instanceof BetaTextBlock:
                echo $block->text, "\n";
                break;
            case $block instanceof BetaToolUseBlock:
                echo "[Tool call: {$block->name}]\n";
                break;
        }
    }
}
```

**Resolved: reading the input.** The first draft wrote `$input->kilograms`. Claude's arguments reach the closure as an array, so `$input['kilograms']` is the right access.

**Resolved: the return value.** The draft returned the price array directly. The closure returns a string, so the array now goes through `json_encode`. A lone number would instead be cast with `(string)`.

**Resolved: output handling.** The draft printed `$block->text` for every block. The loop now separates `BetaTextBlock`, which carries `text`, from `BetaToolUseBlock`, whose `name` identifies the requested tool. Both classes are imported from `Anthropic\Beta\Messages`.

**Open question from the author: can the planned Rust version mirror this structure?** It can't. Anthropic's Rust SDK offers no tool runner, so a Rust port has to implement the manual tool-use loop, handling tool calls and tool results in its own code.